**Headers in the Create Federation Issuer example**

The Create Federation Issuer example for the Claude API (`POST /v1/organizations/federation_issuers`, which registers an OIDC issuer for workload identity federation) sends three headers:

```bash
-H 'Content-Type: application/json' \
-H 'anthropic-version: 2026-10-21' \
-H "Authorization: Bearer $ANTHROPIC_API_KEY"
```

Authentication happens through `Authorization: Bearer`. Despite the variable's name, the value must be an OAuth access token with the `org:admin` scope; Admin API keys are not accepted. The `anthropic-version` header is optional on this endpoint.